Owen, a technical writer, tests `@modelcontextprotocol/server-filesystem` from his terminal and wants to tell it which folders it may use. He hunts for a command-line option that passes the folders along and finds none.

In the Model Context Protocol (MCP), this server learns its allowed directories by calling `roots/list` to ask the client for its roots. The MCP Inspector CLI has no roots flag and no `roots/set` method, so the config file is the only durable way to give a run its roots. Owen configures the roots on the server's entry in `mcp.json`, then selects that entry by name:

```bash
mcp-inspector --cli --config ./mcp.json --server myserver --method tools/list
```

Roots configured for a server are advertised at connect, so the filesystem server receives them when it calls `roots/list`.